Before her team orders conference giveaways through a chat, an office manager named Hannah is asked to write down which actions relate to buying and paying.

For the Fourthwall plugin for Claude, which makes custom apparel and merch and lets users place orders, the marketplace listing shows eleven tools that share the name `checkout_session`:

```
checkout_session
checkout_session_add_product
checkout_session_blanks
checkout_session_checkout
checkout_session_colors_save
checkout_session_detail_previews
checkout_session_editor_init
checkout_session_editor_save
checkout_session_payment_status
checkout_session_retry
checkout_session_status
```

One is the bare `checkout_session`, and the other ten add a suffix. Two end in `status`: `checkout_session_status` and `checkout_session_payment_status`. Two mention an editor: `checkout_session_editor_init` and `checkout_session_editor_save`. Hannah can copy this family into her notes as the checkout tools that Fourthwall lists for its plugin.